An empty `input_transformations` list (`[]`) after a model switch shows that the Claude API kept the replayed thinking blocks. That is the result of upgrading from Claude Fable 5.1, Claude Mythos 5.1, Claude Fable 5, Claude Mythos 5, Claude Opus 5.5, Claude Opus 5, Claude Sonnet 5.5, Claude Haiku 5.5 or earlier Opus, Sonnet and Haiku models to either of two targets. Those targets, which can also use one another's reasoning, are Claude Fable 5.2 and Claude Mythos 5.2.